**Q: I've built subagents in the Python Claude Agent SDK with `AgentDefinition(...)`. Now I'm porting to TypeScript. Do I need to construct something similar?**

No constructor call is needed. In the TypeScript Claude Agent SDK you import `query` from `@anthropic-ai/claude-agent-sdk` and describe each subagent (a separate agent instance the main agent spawns for a subtask) as a plain object, keyed by its name, under `options.agents`:

```typescript
import { query } from "@anthropic-ai/claude-agent-sdk";

for await (const message of query({
  prompt: "Review the authentication module for security issues",
  options: {
    allowedTools: ["Read", "Grep", "Glob", "Agent"],
    agents: {
      "code-reviewer": {
        description:
          "Expert code review specialist. Use for quality, security, and maintainability reviews.",
        prompt: "You are a code review specialist.",
        tools: ["Read", "Grep", "Glob"],
        model: "sonnet"
      }
    }
  }
})) {
  if ("result" in message) console.log(message.result);
}
```

The fields `description`, `prompt`, `tools` and `model` keep their Python names. The auto-approve list changes from `allowed_tools` to `allowedTools`.